A mid-conversation system message, in the Claude Messages API, is an entry in `messages` whose role is written as `role: "system"`. It sits among the conversation turns instead of being passed through the separate `system` argument of `client.messages.create` in the Anthropic Python SDK. Two conditions describe its availability: only supporting models allow it, and no beta header is needed to use it. The array must still open with a `user` message, so the system entry comes later in the list.